A vendor tells Samuel, who approves software access at a property management company, that its tools "only look things up." An agent is waiting on his sign-off, and he wants to check that claim before he grants anything.

MCP Connections - Automations.app, a plugin from Automations.app in the Claude marketplace, includes mcp-read-only-tool-review for this step. The skill reviews MCP tools, the actions an MCP server offers to an agent, before narrowly scoped access is approved.

Four points are under review. The first is actual read-only behavior, which is what Samuel is questioning. The second is downstream effects, and the third is sensitive results. The fourth is account isolation, meaning that accounts are kept separate. The order matters in the skill's description: the review comes first, and the access approved afterward is narrow in scope.